Kwame's Python adapter for saving Claude Agent SDK transcripts needs a configured database client in its constructor, and his test database already holds rows from earlier runs. He wants to know how to feed it to the SDK's conformance suite, `run_session_store_conformance` from `claude_agent_sdk.testing`.

The suite expects a zero-argument factory. A `SessionStore` class can serve as that factory only if its constructor needs no arguments, so Kwame passes a lambda that builds the store:

```python
# MyStore and make_fresh_fake_client are Kwame's own code
await run_session_store_conformance(lambda: MyStore(make_fresh_fake_client()))
```

The lambda also has to solve the leftover rows. The contracts use the same session keys over and over, which means every store the factory hands back must begin with nothing in it. Each call should set up its own isolated storage: a new in-memory fake, a key prefix unique to that call, or a newly created test database.